# Questions and answers: the Tunnel OAuth configuration option

**Where does this option appear?**
An Owner of a Claude Enterprise organization meets **Tunnel OAuth configuration** while adding a custom connector for an MCP server behind an MCP tunnel. The standard steps are to open **Organization settings > Connectors** in claude.ai, click **Add** or **Add connector**, select the custom connector option (**Web**, if a type is requested), and enter the URL, name and authentication settings. The engineer supplies the URL, the settings to choose and any OAuth client ID.

**Should it be on or off?**
In the standard steps it stays off, and the Owner clicks **Add**.

**What makes the standard steps insufficient?**
The OAuth authorization server decides that. If it sits inside your network, or its source-IP allowlist blocks Anthropic, check two things first: whether it has a route on the tunnel, and whether split metadata is in place.

**It has a route but no split metadata. What then?**
That is the case for the option. Follow the procedure for setting the **Tunnel OAuth configuration** in place of the standard steps.

**It has no route on the tunnel. Does the same procedure apply?**
No. Without a route, the procedure to follow is setting up OAuth sign-in, which also takes the place of the standard steps.

**It has both a route and split metadata. Is anything left to check?**
Open the MCP server's `/.well-known/oauth-protected-resource` document and look at `authorization_servers`. The hostname of the authorization server's route must be listed there, or sign-in can fail. When it is listed, continue with the standard steps and leave the option off. When it is missing, edit the document as step 4 of the procedure for publishing split metadata shows.